**What is an ID that starts with `apr_` in Claude Tag?**

*A colleague pasted one into chat and called it the Bundle ID. I expected something that looks like "domain" or "bundle".*

An ID with that prefix fits a domain entry, the allow or block rule that lives in a Bundle. In Claude Tag API responses, a domain entry's `id` starts with `apr_`, while the ID of the Bundle it belongs to is in a separate field, `bundle_id`. The entry's `type` is always `bundle_domain`. The API reference and error messages use the name Bundle Domain for this same object, so search for that term when you look it up. The Claude Tag API is in beta and serves Claude Enterprise organizations only.